**Q: Our quality records are patchy, honestly. One site has no searchable library at all, and another has old NCRs but no CAPAs behind them. What will the history line say in each case?**

The ncr-writeup skill in Anthropic's Claude for Manufacturing plugin covers both. With no searchable quality library, Claude is told to write "no searchable history available" in the nonconformance report (NCR) rather than say nothing. Where prior NCRs exist but have no CAPA (corrective and preventive action) records, the skill has both facts reported: `prior_ncrs_found` counts the prior NCRs, and the line says that whether a fix held cannot be judged. Claude is directed to `reference/recurrence-and-escape.md` for this step.